**Porting a script from Python to TypeScript, and `client.organization.service_accounts` is undefined. Was it removed?**

It exists under a different spelling. The accessor for Workload Identity Federation (WIF) service accounts in the Claude Admin API is spelled differently per SDK language, and TypeScript uses camel case: `client.organization.serviceAccounts`. A service account is the non-human identity that a federated token acts as.

The names in the other SDKs, in case the port goes further:

- Python: `client.organization.service_accounts`
- C# and Go: `client.Organization.ServiceAccounts`
- Java: `client.organization().serviceAccounts()`
- PHP: `$client->organization->serviceAccounts`
- Rust: `client.organization().service_accounts()`

Java and Rust reach it through method calls, so keep the parentheses. In every language the calls authenticate with an `org:admin` OAuth token, never an Admin API key.